Grace supervises three analysts and has an hour to review a cash flow valuation before it goes out. She wants a short list of the usual mistakes.

The initiating-coverage skill's valuation reference, in Anthropic's financial-services repository, names five common pitfalls of Discounted Cash Flow (DCF) analysis:

1. Double-counting growth: projecting high growth without corresponding investment in capital expenditures (CapEx) and net working capital (NWC).
2. Unrealistic terminal growth: it should not exceed long-term GDP growth.
3. Ignoring cyclicality: earnings of cyclical businesses should be normalized.
4. Wrong cash flow definition: the model should use unlevered free cash flow (FCF), not net income.
5. Inconsistent assumptions: the discount rate must match the cash flows, so unlevered FCF is discounted at WACC, the weighted average cost of capital.

Grace checks the model against each one in turn.